**Strange one: I sent my async job's output along with a paused response, the API took it, and Claude told the user about odd text in another tool's output. What happened?**

The timing caused it. When a Claude Messages API response has `stop_reason` `pause_turn` and a server tool or MCP connector call without a result, the API does accept a late result (one sent afterward for an earlier async call) with the paused response. Claude, however, might treat it as text in the other tool's output, tell the user, and wait.

Send the paused response back with no `user` message after it. Hold on to the late result until a response arrives that isn't paused, and send it after that response.